**The unusual example**

An unusual example is a sample in a Claude prompt that shows Claude what to do with a hard case. Include one among your examples on Claude Platform. For a coffee company's review-reply app, the hard case is a review that says only "Meh." The example pairs it with the reply from Sam, the roaster: "Fair enough. Tell me how you brew it and I'll point you at a better bag."